A data team comparing Claude configurations needs two numbers together: the score and the cost per task. It gets them by taking a few jobs out of its production logs, weighting the set like its real traffic, and writing a test of each job's result, such as confirming that the row count is right. Passing tests or a closed ticket serve the same role in other workloads. These result tests are called outcome checks.